Before handing a forecast workbook to the valuation stage, a modeling specialist wants to know which figures will be pulled from it.

Step 1 of Task 3 (Valuation Analysis) in the initiating-coverage skill, from Anthropic's anthropics/financial-services repository, lists what is extracted from the Task 2 financial model. The first group is five years of projections, 2025E-2029E: revenue, EBITDA, EBIT, depreciation and amortization (D&A), capital expenditure (CapEx) and change in net working capital (NWC) by year, along with the tax rate. Unlevered free cash flow is also extracted, from the DCF Inputs tab.

Current balance sheet data follows: total debt, cash and equivalents, net debt (debt minus cash) and diluted shares outstanding. Last is scenario data, meaning the revenue compound annual growth rate (CAGR) and terminal margin for each of the bull, base and bear cases. She can check her workbook against that list before the handoff.